Step 4 of Anthropic's single-agent-loop-kit skill reviews neighbouring tasks after a subagent becomes a tool. Tasks that chain it with others, where another agent uses what it found, show whether the structured result helps or loses detail the old free-text summary carried. In tasks that never used the subagent, the main agent should not start calling the tool where it did not delegate before, and "Paths that changed" in the comparison shows any new route. The main agent's input tokens per call are checked as well, since a longer prompt and one more tool definition are paid on every call of every task.